`/path/to/mcp-tunnel/data` stands for the full path of the `data/` directory of a Claude Enterprise MCP tunnel install that you removed from a Docker Compose host. Deleting it removes that install's credentials:

```bash
sudo rm -r /path/to/mcp-tunnel/data
```

The full path protects other directories named `data`. Run this for the departing install only, and if you moved the certificate authority (CA), first check that it's on the new first host.